**Folder trust when a teammate is brought back**

Folder trust decides whether Claude Code re-applies a subagent definition to an in-process agent team teammate that it brings back after the teammate stopped running. A definition from a project's `.claude/agents/` directory or an `--add-dir` directory is re-applied only if you've trusted the folder the agent file is in. Trust granted to a parent folder doesn't count. Until then, the teammate has none of the definition's tools or instructions, only the tools Claude Code adds to every in-process teammate. Agent teams are experimental (`CLAUDE_CODE_EXPERIMENTAL_AGENT_TEAMS=1`).